**The `builtin_websearch_call` event**

`builtin_websearch_call` is an event that the built-in `websearch` server in Claude Desktop on third-party (3P) emits on the desktop application's own stream. It reports the search provider, query length, result count, duration, and status, and it never contains the query text. The app exports it only when `otlpDesktopLogLevel` is `info` or `debug`; at the default `error` level, the event is not exported.